**Q: If our token endpoint is overloaded, will Claude Tag hammer it with retries? Can we tell it to back off?**

Claude Tag pauses after a failure. In an authorization server connection, Claude exchanges an identity token for an access token at your token endpoint. When that exchange is refused or fails for any other reason, the agent's request fails with an error, and Claude doesn't try the exchange again for a few seconds.

You can lengthen the pause. If your token endpoint responds with `429` or `503` and includes a `Retry-After` header, that header extends the wait before Claude's next attempt.